Leila's script prints a line whenever her Claude agent changes the state of a checklist item. She indexes the input with one hard-coded key, and she wants code that won't raise an error if that key is absent.

For todo tracking in the Python Agent SDK, status changes arrive as `TaskUpdate` tool calls, read from a `ToolUseBlock`. A tracker can look for the task ID under three key names in turn, `taskId`, then `id`, then `task_id`, and ignore the call when none is set:

```python
if block.name == "TaskUpdate":
    task_id = (
        block.input.get("taskId")
        or block.input.get("id")
        or block.input.get("task_id")
    )
    if not task_id:
        return
```

This belongs in the handler that processes each tool call. `TaskUpdate` calls show up by default only on Claude Opus 4.7, Claude Sonnet 4.6, Claude Haiku 4.5 and earlier models. On any other model, Leila opts in, for instance with `env={"CLAUDE_CODE_ENABLE_TODO_TOOLS": "1"}`.